Bulk tagging of lyrics already runs well at a sheet music store, and now its developer wants to opt that PHP job into a beta feature. She worries about having to relearn the method names and is unsure which calls accept the opt-in.

The Claude PHP SDK offers the Message Batches API under a beta namespace, `$client->beta->messages->batches`. It has the same names as `$client->messages->batches`, so the structure of her code stays. The addition is a `betas:` argument, taken by both `create()` and `resultsStream()`.

```php
$batch = $client->beta->messages->batches->create(requests: $requests, betas: $betas);

// Poll $client->beta->messages->batches->retrieve($batch->id) until processingStatus === 'ended'.

foreach ($client->beta->messages->batches->resultsStream($batch->id, betas: $betas) as $entry) {
    echo $entry->customID, ': ', $entry->result->type, "\n";
}
```

`$betas` stands for the betas she is enabling. Because the names match, results are still read with `resultsStream()` rather than a `results()` method, and matched on `$entry->customID`.